**Q: I'm new to the corporate-legal plugin in Anthropic's claude-for-legal repo. Our data room is huge, and half my team would sooner use an outside review platform anyway. Is there anything in the plugin for passing the work along?**

There is a skill for that, called `ai-tool-handoff`. It hands bulk document review to Luminance or Kira. Two conditions call for it: the corpus of documents is too large, or the team prefers a dedicated platform. Either one is enough, and your situation seems to involve both. The plugin also has its own batch review skill, `tabular-review`, which builds a spreadsheet of document rows and data-point columns. That skill advises running it first on whatever it can handle and handing off only the residue.